**I built my first MCP server and I'm tired of publishing it by hand. How do I get GitHub to do it for me, and where does the config go?**

Use GitHub Actions. Inside your server's project directory, create a workflow file at this path:

```
.github/workflows/publish-mcp.yml
```

That YAML file describes the job that publishes your Model Context Protocol server to the MCP Registry. In the example workflow it is named `Publish to MCP Registry`, it fires when you push a version tag, and it finishes by running the `mcp-publisher` command-line tool to log in and publish. The MCP Registry is still in preview, so breaking changes or data resets may happen before general availability.